`/brand-voice:generate-guidelines` is the Guideline Generation command in Brand Voice, Tribe AI's plugin for Claude Cowork. It synthesizes brand materials into LLM-ready guidelines with four parts: voice pillars, tone parameters, a "We Are / We Are Not" framework that gives Claude a clear operating boundary, and terminology standards that reflect real company language rather than aspirational copy. A user can run it bare or name the inputs to draw on:

```
/brand-voice:generate-guidelines
/brand-voice:generate-guidelines from the discovery report and these 3 PDFs
```